"Why are there three extra line items?" asks the developer of an appliance-repair assistant while filling in a cost spreadsheet. The assistant puts the same large parts catalog in front of every technician's question, and she wants to stop paying full input price for that repeated text.

Prompt caching fits: the repeated part of a prompt is written to a cache and read back on later requests. On Claude Opus 4.8, where base input costs $5 per million tokens (MTok), the three rates are:

| Operation | Price |
| :---- | :---- |
| 5-minute cache write | $6.25 / MTok |
| 1-hour cache write | $10 / MTok |
| Cache read | $0.50 / MTok |

Both writes cost more than ordinary input, while a read costs 10% of it, so the saving comes from reads. The $0.50 figure is specific to Claude Opus 4.8, because cache read prices differ by model.